**Q: Our company runs Infor M3. Is there a Claude plugin for it, and what do we need before it will work?**

Yes. Infor Industry AI for Claude is a plugin listed in the Claude marketplace at claude.com/marketplace/plugins/infor-industry-ai-for-claude. It is aimed at three groups of people who work in Infor M3: buyers, production planners and customer service reps. The listing states one prerequisite, the M3 connector, which it identifies as M3 BE MCP. If you are planning a rollout for a purchasing, planning or customer service team, that connector has to be in place, because the plugin requires it.